# Hiding rollups versus inspecting them in TRES Finance queries

A TRES Finance rollup rule consolidates repetitive sub-transactions into aggregated ones of type ROLLUP or ROLLUP_FEE. The tres-rollup-rules skill in the TRES Finance plugin for Claude Code treats these in two opposite ways on the `subTransaction` query, depending on the question being asked.

| | Hiding rollups | Inspecting rollups |
|---|---|---|
| Question | What would a new rule capture? | What has an existing rule produced? |
| Arguments | `excludeRollups: true` | `type_In: ["rollup", "rollup_fee"], typeId: "<rule_id>"` |
| Caution | `onlyRollup: false` is a no-op and does not replace it | `typeId` means the rule id only when paired with a rollup `type` |

Hiding is the default for discovery. The skill instructs Claude to put `excludeRollups: true` on every discovery and count query, because dropping ROLLUP and ROLLUP_FEE rows makes the counts match the rollup engine's own selection. Without the flag, a group that an earlier rule has rolled up would be double-counted.

That flag belongs to a small set of boolean filters. Its neighbors are `excludeGasFees: true`, which leaves out gas and fee sub-transactions, `excludeSpam: true`, which leaves out spam, and `internalTransfer: true`, which restricts results to internal transfers.

Inspection goes through the type filter instead, and casing matters there. Both `type: String` and `type_In: [String]` expect lowercase FinancialAction values such as `"gas"` and `"reward"`, and the inspection arguments likewise use `"rollup"` and `"rollup_fee"`. The `subtxType` enum in the rollup rule mutation is UPPERCASE. Grouping with `groupBy: ["type"]` is also supported.